# Case Study: Pinning Server-Side Fallback to Standard Speed in a Polyglot Backend

Consider a company whose Go, Java, C#, PHP and Rust services all send Claude API requests with `speed: "fast"` and `fallbacks: "default"`. Server-side fallback hands their refused requests to another model. The platform group wants first attempts fast and fallback attempts standard.

**Starting behavior.** With no `speed` on an entry, an attempt runs and is billed fast whenever the request asks for fast speed and the company has fast mode on that model. It drops to standard otherwise, for instance once the model's fast mode rate limit is reached.

**First change.** `fallbacks: "default"` has to go, since it allows no per-entry `speed`. The services name their fallback models, and a `speed` on a named entry then overrides the request's.

**Second change.** The group weighs the possible values. Leaving `speed` unset keeps the starting behavior, and `"fast"` means fast only, so both are out. `"standard"` runs at standard speed. `null` does the same under the `server-side-fallback-2026-07-01` beta, but `server-side-fallback-2026-06-01` treats it as not set.

Services on the 06-01 beta therefore use `"standard"`. Those on 07-01 can use either, and the ones that choose null write it in their SDK's form:

| Service | Null `speed` |
| --- | --- |
| Rust | `Nullable::Null` |
| PHP | `BetaFallbackParam::with(model: $model)->withSpeed(null)` |
| Go | `ExtraFields: map[string]any{"speed": nil}` |
| C# | `new BetaFallbackParam(model) { Speed = null }` |
| Java | `.speed(Optional.empty())` |